After an admin at an event-staffing agency adds a scheduling-tool login for Claude in Slack, the agency's monitoring script logs a new website rule that nobody remembers creating. The developer considers writing a second parser for these surprise records.

One parser is enough. In Claude Tag event names, a proxy rule is either a domain entry or the hosts and paths that get a Bundle credential. Adding a credential therefore records `ccr_agent_proxy_rule_created` in the Activity Feed, and changing its hosts or paths records `ccr_agent_proxy_rule_updated`. These events have the same fields as those for domain entries, including `hosts`, `ports`, `methods`, `path_pattern_count` and `action`.

The script should simply stop assuming that every rule event concerns a domain entry. No rule event contains the credential's secret or its path text. The Claude Tag API is a beta for Claude Enterprise organizations only.